**Q: I've hired for both startups and regulated firms, and the ads read nothing alike. Does job-post-builder force one house style on every post, or how does it pick a voice?**

It doesn't prescribe a single tone. The Job Post Structure Guide in the job-post-builder skill of Anthropic's Small Business plugin says the tone of a job post should match the company's voice, and it draws the same contrast you do: "A startup sounds different from a regulated enterprise." The guide gives Claude two ways to work out the right voice. Claude is told to ask the user if it is unsure, or to infer the tone from any existing materials it has found.